**How to Find Claude for Financial Advisors and Work With Its Output**

Claude for Financial Advisors is a plugin that Anthropic has announced as available. It packages skills for advisors together with new connectors to three kinds of software: portfolio platforms, planning tools, and CRMs, meaning customer relationship management systems. The steps below cover where the plugin is located and how work is divided between Claude and the advisor.

**Step 1: Open Cowork's plugin browser.** Anthropic directs users there to find the plugin.

**Step 2: Look for the plugin by name.** It is called Claude for Financial Advisors, and both the advisor skills and the connectors are part of that one bundle.

**Step 3: Have Claude prepare the material.** Within the plugin, Claude's part is to prepare briefs and drafts.

**Step 4: Approve staged actions.** For actions such as CRM updates, Claude stages the action, which means that it sets the action up for the advisor to approve. The approval belongs to the advisor.

As an illustration, suppose a record in an advisor's CRM needs updating. With Claude for Financial Advisors, Claude stages that update, and the advisor is the person who decides whether to approve it.